The build-campaign component of the Spotify Ads API plugin, available in the Claude marketplace, creates a full campaign from a plain-text description. A full campaign here means the campaign itself plus its ad sets and ads. The component parses the natural-language description into structured API calls, and it prefers the draft workflow for safer creation with batch validation.